A fall from 75.6% to 68.9% of tasks solved, with cost per solved task rising from $5.38 USD to $5.94 USD at list prices, might suggest that a 128,000-token cap hurts Claude Opus 5.5 compared with 64,000. The cap is not the explanation: zero attempts were cut off at either value, and each figure is one run. On the same internal repository-task benchmark from Anthropic, at default effort, a `max_tokens` of 16,384 did bind, ending 25% of attempts and solving 57.6% at $5.38 USD.